# Flashcards: exact strings and values for the claude-api skill

Cover the backs and recall each answer. `claude-api` is an open-source Agent Skill with reference material for the Claude API, and `/claude-api migrate` is its subcommand for moving code to a newer Claude model.

**Front:** Which identifier follows `/plugin install` in Claude Code?
**Back:** It is `claude-api@anthropic-agent-skills`. Run `/plugin marketplace add anthropics/skills` beforehand, or tell Claude Code "Install the claude-api plugin from the anthropics/skills plugin marketplace".

**Front:** A Rust project uses the skill. What examples does it get?
**Back:** It gets cURL/raw HTTP examples. Rust is unsupported as a language, as are Swift and C++.

**Front:** Name three beta headers that a migration may delete.
**Back:** Examples are `interleaved-thinking-2025-05-14`, `effort-2025-11-24` and `fine-grained-tool-streaming-2025-05-14`. The condition is that the target model doesn't require them.

**Front:** Which field does effort calibration concern, and what is the example for Claude Opus 5?
**Back:** The field is `output_config.effort`. The skill recommends a starting point per target model, and for Claude Opus 5 that is the default, `high`.

**Front:** What replaces `thinking: {type: "enabled", budget_tokens: N}`?
**Back:** Adaptive thinking replaces it, written `thinking: {type: "adaptive"}`. This is a breaking parameter change that the migration handles.

**Front:** What happens to the `anthropic.` prefix in an Amazon Bedrock model ID?
**Back:** It stays. Platform-specific ID formats are preserved, and changes for features that partner-operated platforms don't offer are skipped.